A plant manager is writing a short cheat sheet for her purchasing staff. They keep asking what to type when they want help finding someone to make a part, and she wants to give them real examples.

In Claude for Manufacturing, people describe what they need and the right skill picks it up. The `supplier-quote-request` skill is meant to be used when someone says things like these:

- "source this part"
- "send an RFQ to suppliers"
- "we need an alternate supplier"
- "get quotes on this"
- "who else can make this?"
- "chase the suppliers"
- "compare these bids"
- "we're going with this supplier"

An RFQ is a request for quote. The phrases span the whole sourcing event, from building the request to following up, comparing bids and recording the buyer's decision. Even after "send an RFQ to suppliers," the buyer is the one who sends.